# Case study: an AKS service and a Container Apps job share one route to the Claude API

A company runs a search service on Azure Kubernetes Service (AKS) and a nightly summarization job on Azure Container Apps, both in one Microsoft Entra tenant. Each needs to call Claude. With Workload Identity Federation, each presents a JSON Web Token (JWT) issued by Microsoft Entra ID and receives a short-lived Anthropic access token. Because the setup keeps the same shape across Azure platforms, most of the work is common to both.

**Done once for the tenant.** Entra needs an app registration that represents the Claude API audience. One is enough, and both workloads request tokens for it:

```bash
APP_ID=$(az ad app create --display-name claude-api-federation --query appId -o tsv)

az ad app update --id "$APP_ID" \
  --identifier-uris "api://$APP_ID" \
  --set api.requestedAccessTokenVersion=2

az ad sp create --id "$APP_ID"
```

The last command creates the service principal, without which the audience does not resolve.

**Different per platform.** The search service uses Entra Workload Identity, the path for AKS. The nightly job uses a managed identity and requests its JWT from the platform's local token endpoint, as it also would on a VM, a VM Scale Set, App Service or Functions. Token acquisition is the sole difference. Both tokens name the tenant-specific Entra issuer and carry a managed identity's object ID in `sub` and `oid`, the claims available to an Anthropic federation rule.

**Identical at runtime.** Each workload sends its Entra token to `POST /v1/oauth/token`. Anthropic returns an access token of the form `sk-ant-oat01-...`, and the workload calls Claude with it.